**Fifteen invitees, a limit of ten: an example of tool error recovery**

An all-hands request with 15 email addresses goes to `claude-opus-5-6` through the Claude API. The expected reply says the calendar allows only 10 attendees per event, then proposes splitting the meeting into two sessions or asks which 10 people to prioritize. Claude learns the limit from an error message returned in a `tool_result` flagged `is_error`. That message originates in the application's Python function `run_tool`, which raises on oversized `create_calendar_event` calls and also on unrecognized tool names.

```python
# inside run_tool(name, tool_input), for create_calendar_event
if "attendees" in tool_input and len(tool_input["attendees"]) > 10:
    raise ValueError("Too many attendees (max 10)")

# last line of run_tool, when no tool name matched
raise ValueError(f"Unknown tool: {name}")
```